SEP-2148 (MCP Contributor Ladder, created 2026-01-15, status Final) specified a three-step reference implementation for the Model Context Protocol project, to be carried out upon acceptance. The contributor ladder was to be added to `docs/community/contributor-ladder.mdx`. Nomination issue templates were to be created in `.github/ISSUE_TEMPLATE/`. The format of `MAINTAINERS.md` was to be updated to reflect role distinctions.